# Interview question: planning a Claude model upgrade

**Prompt to the candidate.** "Our agents run on older Claude models. Newer versions exist. What do you do before switching, and what savings do you expect?"

**A strong answer covers the process.** The candidate should say that editing the model ID is not enough, since that alone can cause errors, and should name the steps: check the new model's data retention requirements, follow its migration guide, audit prompts against it, sweep effort (the setting for how much the model thinks, calls tools and self-verifies), and compare score and cost per completed task with the current model.

**A strong answer asks how often the old model fails.** Where older models mostly fail, the pass rate decides the saving. Terminal-Bench 3 at `high` effort is the example: Claude Opus 4.7, Claude Opus 4.8 and Claude Opus 5 solved 7%, 15% and 41% of tasks, at $183 USD, $63 USD and $28 USD per solved task. Where older models already solve most tasks, the cost of each attempt decides it.

**A strong answer knows that outcomes vary by family.** On Anthropic's SWE-bench Pro subset at default effort, Claude Fable 5.1 matched Claude Fable 5's score, roughly, at 43% less per solved task. Claude Sonnet 5 beat Claude Sonnet 4.6 by 5 points at 16% less.

**Follow-up.** "What if both levers move?" On the Claude Managed Agents task set, attempts passed rose from 62% with Claude Haiku 4.5 as served to 93% with Claude Haiku 5.5 at `medium`, while token cost per attempt fell from $0.041 USD to about $0.010 USD. That is about 84% less per passed attempt. Credit candidates who note it comes from one run per model.